**MCP calls get in, but the Claude API is unreachable**

A network can accept incoming MCP tool calls from `160.79.104.0/21` and still fail to connect out to the Claude API. The incoming rule governs only that direction, even though the addresses overlap. Outgoing connections need their own rule for Anthropic's inbound addresses, one of which is `160.79.104.0/23`. That inbound range is intentionally a subset of the outbound range `160.79.104.0/21`, and the reverse also holds: an outgoing rule doesn't admit Anthropic's incoming requests.